An empty form is open on Anika's screen. She manages software for a game studio that runs Claude Desktop on third-party inference, and she wants the producers to ask Claude about player data in BigQuery. A colleague has sent her the ID and secret of a Google OAuth client of the **Desktop app** type.

The form is a blank managed MCP server entry on the **Connectors** page of the Enterprise Admin Console. For Google's BigQuery server, Anika fills it in this way:

| Field | Value |
| - | - |
| **Name** | `BigQuery` |
| **Transport** | **Streamable HTTP** |
| **URL** | `https://bigquery.googleapis.com/mcp` |
| **OAuth** | **Bring your own client** |
| **Client ID** | The Desktop-app client's ID |
| **Client secret** | The same client's secret |
| **Authorization server** | `["https://accounts.google.com"]` |

**Bring your own client** is needed because Google's remote MCP servers don't support dynamic client registration. She clicks **Save changes** to finish.